A customer who finds unused IAM roles in an Enterprise Frontier Safeguards (EFS) storage stack is seeing intended behavior. Anthropic assumes these roles to work with the customer's bucket, and the full set of seven is always created so that a later change in what the bucket keeps needs no stack update. The roles come from the EFS CloudFormation template, which also builds, in the same AWS account, one KMS key and the one S3 bucket it encrypts, where retained data, transcripts and review files are stored.